**Briefing: four sectors held back by legacy systems**

Anthropic's Code Modernization Playbook describes four sectors as ripe for disruption because they still depend heavily on legacy systems. That dependence, it argues, lets innovative competitors capture market share through superior digital experiences and operational efficiency. Its assessment of each sector follows.

**Financial services.** Many banks continue to run massive codebases that process trillions in daily transactions, yet these systems struggle with real-time processing. This can limit a bank's ability to offer instant payments, real-time fraud detection and personalized services, all of which digital-native competitors supply as standard features.

**Healthcare and pharma.** Statistical computing systems running SAS or proprietary languages often lack the flexibility to take in modern AI/ML capabilities. Those capabilities could potentially accelerate drug candidate identification or improve predictions of trial outcomes. Researchers also run into outdated limits, such as having to process genomic data in batches when contemporary systems can handle it in real time.

**Retail.** Inventory systems developed decades ago remain in service at many retailers. Where point-of-sale systems update stock only through nightly batches, buy-online-pickup-in-store and real-time inventory visibility become problematic. Customer expectations of real-time visibility and channel integration have been shaped by Amazon and other digital-native retailers.

**Manufacturing.** Proprietary automation code produces vendor lock-in, which prevents Industry 4.0 adoption and smart factory initiatives. Legacy systems designed for isolated production lines cannot integrate with modern enterprise planning and optimization tools. Manufacturers unable to collect and analyze real-time production data cannot implement predictive maintenance.